**`api.anthropic.com` and console-managed Claude Desktop on 3P**

`api.anthropic.com` is the host from which Claude Desktop on third-party (3P) downloads its configuration when that configuration is managed in the Enterprise Admin Console, the browser-based editor on claude.ai. The download happens at every launch of the app. Until it succeeds, the app can't connect to the organization's inference provider.